`customHeadersHelper`, the Claude Code setting (v2.1.341 or later) for a command that generates HTTP headers, is a string: an absolute executable path or a shell command line. It is unset by default and belongs in user or managed settings.

```json
{
  "customHeadersHelper": "/usr/local/bin/gateway-headers.sh"
}
```

If managed settings define `ANTHROPIC_CUSTOM_HEADERS`, Claude Code ignores the key anywhere outside managed settings. A command placed in the same managed settings file or MDM policy as `forceLoginGatewayUrl`, the key for the cloud gateway's login URL, takes precedence over server-managed settings.